Exit status 1 plus a printed message is what Claude Code produces in background sessions and non-interactive mode when the organization's settings must load before a session starts and they can't be loaded. The other form of this error lets the session begin on its own once the settings load, closing the dialog at that moment. That dialog is titled `Claude Code can't start this session yet`.